One ECDSA key and one ML-DSA-65 key make up the list of checkpoint signers that Anthropic publishes for the beta Access Transparency transparency log. The `ecdsa_p256_sha256` entry is marked as the current signing key, with service dating from 2026-08-17, and its key hash is `1dff5fe4`. The `ml_dsa_65` entry joins it on 2027-02-05 and signs in parallel with the ECDSA key. In the published key fingerprints table, that second entry appears under the key hash `acf4766b`.